GIS Cloud is a plugin listed in the Claude marketplace. The listing sums up its purpose in one line: "Run your entire GIS workflow in plain language: maps, data, analysis, field apps, and reports." GIS stands for geographic information system, and the plugin lets a person carry out that kind of work by describing it to Claude in everyday words, across all five of the areas that the line names.